Aisha, a product manager at a company that runs online cooking classes, questions a line in the sprint plan. An engineer wants to build a bare one-screen call page for their React Native Zoom Video SDK app, and she asks why the team doesn't simply test through the sample's existing navigation.

The engineer's reasoning comes from the event handling example in the Zoom plugin, a partner-built Claude plugin in Anthropic's knowledge-work-plugins repository. According to that example, a minimal custom session screen "gives fast validation of core media and event paths without relying on sample navigation complexity." The screen it describes holds join and leave actions, mute-unmute and video on-off controls, a camera switch and speaker toggle, remote participant video tiles, and a timestamped event log panel. Everything Aisha's team needs to check core media and events sits on that one screen.